`Client` in the Python SDK for the Model Context Protocol (MCP), protocol version `2026-07-28`, performs discovery while it connects to a server. The results are then available on the client object, for example as `client.server_capabilities`. The pseudo-code below opens a stdio connection and checks for tool support, with `app` standing for the AI application.

```python
# Pseudo Code
async with Client(stdio_client(server_config)) as client:
    if client.server_capabilities.tools:
        app.register_mcp_server(client, supports_tools=True)
    app.set_server_ready(client)
```